**How use-case-triage handles a destination outside the privilege circle**

The `use-case-triage` skill in Anthropic's claude-for-legal `privacy-legal` plugin tells Claude what to do when output appears headed outside the privilege circle, to recipients such as a public channel or vendor that the skill says waive protection. Claude should flag it and offer (a) the privileged version for legal only, (b) a sanitized version for the broader channel, or (c) both. It should not silently apply a privileged header and then help paste the output somewhere the header won't protect it.